`cache_miss_reason` is the attribute that Python code inspects once it knows a Claude API cache diagnostics result exists. Take `r2`, an Anthropic Python SDK response whose request set `diagnostics={"previous_message_id": r1.id}` to reference the earlier response `r1`. Three branches cover it:

```python
if r2.diagnostics is None:
    print("No divergence detected.")
elif r2.diagnostics.cache_miss_reason is None:
    print("Comparison still pending.")
else:
    print(f"cache_miss_reason: {r2.diagnostics.cache_miss_reason.type}")
```

A missing `diagnostics` value means no divergence was detected on this turn. A result whose `cache_miss_reason` is `None` means the comparison had not finished. Otherwise, `.type` holds the reason.